**What `marketplace_sync_plugin_not_scannable` predicts**

`marketplace_sync_plugin_not_scannable` is the `error_code` of a warning that marketplace validation (Plugins API, Claude Enterprise only) can list under `plugin_warnings`. It means validation estimates that the plugin's files are too repetitive for the content scan. Two qualifications apply. The organization's scanning setting plays no part, so the warning is included even where plugins are not scanned. Its absence also proves nothing, because a scan can end `errored` for a plugin that never received the warning. Like any warning, it does not turn the report's `valid` field to `false`.